A chief operating officer at a logistics firm hears every department head claim that their work is too particular for an AI tool, and she wants to know where one could fit and how to begin without a company-wide rollout.

Anthropic's guide "Deploying Claude across your organization" answers the first part broadly: every function has work that is high-volume, information-dense and process-driven, and the guide says that this is exactly the shape of work office agents like Claude Cowork are good at. By that reasoning, she can look for such work in each department instead of hunting for one special team.

On the second part, Anthropic suggests three steps in order. Teams start with a pilot, evaluate the results, and scale from there. For her, that means the wider rollout comes after a pilot has produced results she can evaluate.